Mei, a platform engineer, is building a timeline of the tunnels her team has set up for its MCP connections. Some setup records come with a token id and others don't, and she suspects her export is dropping data.

The difference is expected. The activity feed of Anthropic's Compliance API records a `tunnel_created` activity when an MCP tunnel is created, and it includes `tunnel_id`.

```
GET /v1/compliance/activities?activity_types[]=tunnel_created
```

The optional `tunnel_token_id` is the id of the tunnel token that was issued with the tunnel and returned once in the create response. It is set only when creating the tunnel also issued its token. For a tunnel whose token is revealed separately, the field is absent, so Mei should key her timeline on `tunnel_id` and treat `tunnel_token_id` as optional.